**Odd one: my shell tool threw an error quoting a URL Claude had typed, and afterward web fetch opened that URL. Bug?**

That is the default behavior. The Claude API's web fetch tool won't fetch a URL that exists only in Claude's own output, but client-side tool results (what your application's tools return) are an allowed source. They stay allowed when they merely echo text Claude produced. An error message that quotes its input qualifies, as does a command that prints its input or a tool that runs Claude's code and prints a URL.

To exclude every client-side tool result, use the `url_sources` parameter:

```json
{
  "type": "web_fetch_20260318",
  "name": "web_fetch",
  "url_sources": {
    "client_tool_results": { "type": "none" }
  }
}
```

A URL seen only in those results then returns `url_not_in_prior_context`.